Pre-launch communication for Claude Cowork goes out two weeks before launch. It includes a message from leadership explaining what Claude Cowork is, why the organization is adopting it, and what users can expect, with emphasis on the point that it is for delegating real work and not just chat. At this stage users should also get the training schedule and pointers to self-service resources, and learn who their department champion is. A champion is an enthusiastic adopter who helps peers get going.